**Do the reference assets match the manual Cloud Run command?**

*I believed the Google Cloud reference assets for Claude apps gateway produce exactly what the example `gcloud run deploy` command does. Any differences?*

They differ on one default. The assets in `examples/gateway/gcp` of the `anthropics/claude-code` repository and the example command agree on two points: Cloud Run ingress is `internal`, and neither creates a load balancer.

The difference is how unauthenticated requests get past Cloud Run's invoker IAM check, which has to admit them because the gateway runs its own OIDC sign-in. The example command disables the check:

```bash
--ingress=internal --no-invoker-iam-check
```

The reference assets instead default to granting `allUsers` the `run.invoker` role. Look at that grant when you review them, since they are working examples to adapt and not a supported production artifact.